**Missing UUIDs, unrecognized options, and where they point**

If user messages in a Claude Agent SDK application lack UUIDs, or the checkpointing options you pass are not recognized, treat the problem as a file checkpointing one. The troubleshooting guidance for that feature also handles three error texts: `ProcessTransport is not ready for writing`, `File rewinding is not enabled`, and `No file checkpoint found`. All five symptoms are tied to file checkpointing, so that feature is where the diagnosis starts.